HTTP `403` from an MCP server leads Claude to re-authenticate the user of a connector in exactly one case: the response includes `WWW-Authenticate: Bearer error="insufficient_scope"`. That combination requests scope step-up, in which a signed-in user is re-authorized because their token lacks a scope that the tool needs.

```http
HTTP/1.1 403 Forbidden
WWW-Authenticate: Bearer error="insufficient_scope", scope="orders:write"
```

Every other `403` is surfaced by Claude as a terminal error. A server using lazy authentication should therefore refuse unauthenticated calls to protected tools with `401`, not with a plain `403`.